A family law student preparing a motion to modify worries about the details that surround the argument: who must receive a copy, by what method, by what date, and whether the judge limits length or typeface. The jurisdiction step of `/legal-clinic:draft`, a skill in the legal-clinic plugin of Anthropic's claude-for-legal repository, covers these along with caption format. Service requirements mean who gets served, how and by when under the court's rules. Local quirks include page limits, font requirements and standing orders.

The skill's instruction to Claude is to apply the rules that were ingested into the clinic's configuration and flag those that weren't. He can therefore see which points rest on loaded rules and which remain open. If his matter is in a different court or state from the one configured, he confirms with his supervisor before relying on any format or deadline.